**Checking whether a Messages API feature has BAA coverage**

To tell whether a feature used in a Claude API request falls under Anthropic's Business Associate Agreement (BAA), compare it against a fixed list, because unlisted features are uncovered. The list holds the text editor tool, the bash tool, web search, memory, structured outputs and prompt caching, and it applies to organizations whose BAA version was accepted after 4/1/26. All six belong to the Messages API, which itself counts as an Eligible Service under the BAA.